A developer at a furniture warehouse wants an agent to query stock levels from a server on the company's private network. The stack is deployed, but the outbound link never comes up, and she has started reading logs from every container at random.

Her setup is an MCP tunnel on Claude Platform, a feature in research preview. A request through the tunnel can fail at three layers, diagnosed in order: the outbound connection to the tunnel edge, the inner TLS from Anthropic to the proxy, and then routing and IP validation toward the upstream MCP server. A tunnel that won't connect points to the first layer, so the cloudflared logs come first; cloudflared is the component that connects out to the edge.

She should look for two common causes: a `TUNNEL_TOKEN` that is missing, expired or copied incorrectly, and a firewall blocking outbound TCP/UDP on port 7844 to the tunnel edge.